**Why a required rule should not live only in Claude Code's managed CLAUDE.md**

An administrator might assume that organization-wide instructions always reach a Claude Code session, since developers cannot drop the managed CLAUDE.md through the `claudeMdExcludes` setting. A gap remains, because a session launched with all CLAUDE.md loading disabled goes without the managed text along with every other CLAUDE.md. The centrally deployed file is therefore suited to guidance. Anything that has to be enforced, such as blocking a command, goes into managed settings, where `permissions.deny` is one example.